Tony Severino is a Chicago-area painting contractor who has run his own firm since 1984. According to Lina Ochman's September 10, 2026 article on Anthropic's Claude SMB Tour, he has Claude read PDF blueprints floor by floor to help him prepare bids. On an early bid he caught Claude using a floor-area multiplier instead of real wall measurements, and he now asks it to "show me your work."